`IZoomVideoSDKCanvas` and `IZoomVideoSDKRawDataPipe` are the per-user objects at Level 4 of the Zoom Video SDK for Windows singleton tree, as laid out in the Zoom plugin's "SDK Architecture Pattern" guide. Both are reached from an `IZoomVideoSDKUser`, here called `user`, rather than constructed by the app:

```cpp
// Level 4: Canvas/Pipe (per user)
IZoomVideoSDKCanvas* canvas = user->GetVideoCanvas();
IZoomVideoSDKRawDataPipe* pipe = user->GetVideoPipe();
```